# Decision guide: choosing and changing triggers for a Claude Code cloud scheduled task

A cloud scheduled task (formerly routine) is a saved Claude Code prompt with repositories and connectors, and it starts whenever one of its triggers matches. The feature is in research preview on Pro, Max, Ultra, Team and Enterprise plans.

| What you need | Trigger | Where to set it |
|---|---|---|
| Hourly, daily or weekly runs | Schedule preset | Web dialog, or describe it to `/schedule` in the CLI |
| A cadence with no preset, such as every two hours | Cron expression `0 */2 * * *` | **Custom** in the edit dialog after creating the task, or `/schedule update` |
| One run at a set timestamp | One-off schedule | Web, or `/schedule` with a time phrase |
| Reaction to repository events | GitHub | Edit on the web, or ask Claude in the CLI |
| A start from an HTTP request | API | Web only, at claude.ai/code/routines |

Two limits affect the choice. A cron expression that would run more often than once per hour is rejected, so a schedule trigger can't provide a ten-minute cadence. A one-off run, which suits a reminder later in the week, a cleanup PR after a rollout or follow-up work once an upstream change ships, counts against the same hourly limit as any other scheduled run.

The choice can be revised at any time in the **Trigger** row of the task's edit dialog, and one task can hold several triggers. When it has two or more, each shows a trash icon. Removing a schedule or GitHub event trigger takes a click on that icon followed by **Save changes**. An API trigger is removed by deleting its token, which has to be done on the web because the CLI can't manage the token.